Permissions on both the Google side and the Anthropic side are needed before anyone can offer Enterprise Frontier Safeguards (EFS), in beta, to end customers on Claude models on Google Cloud (Google managed). Check the Anthropic organization first. One that came through Google Cloud Marketplace won't do, since the setup calls for an organization created as a company on the Claude Console at platform.claude.com. Within it, you need to be an Organization Admin, and on the Google Cloud project you need the Owner role.